A team lead at an insurance startup keeps a text file where engineers are supposed to note each revision of their claims-triage AI worker. The notes are patchy, and she would rather ask the platform which revisions exist.

The Anthropic TypeScript SDK provides this under the beta namespace, in `client.beta.agents.versions`:

```ts
client.beta.agents.versions.list(agentID, { ...params });
// GET /v1/agents/{agent_id}/versions
// returns BetaManagedAgentsAgentsPageCursor
```

Passing the agent's ID as the first argument lists that agent's versions. The return type, `BetaManagedAgentsAgentsPageCursor`, is the same one that `client.beta.agents.list` returns, so code her team has typed for the agent list can accept the version list as well. `list` is the only method under `client.beta.agents.versions`.